**Q: I assumed Claude Code users have to hand-edit an MCP config to use TestDino. Is that the only route?**

No. TestDino is also packaged as a Claude Code plugin. You add the TestDino marketplace and then install the plugin from it with two commands:

```text
/plugin marketplace add testdino-hq/TestDino-Plugins
/plugin install testdino@testdino-plugins
```

The first command registers the `testdino-hq/TestDino-Plugins` marketplace, and the second installs `testdino` from it. Installing loads both the TestDino skills and the remote MCP server, which is the hosted service that connects AI coding agents to TestDino test data. Start a new chat afterwards and sign in when prompted. The TestDino tools become available in Claude Code at that point.